Hobbyists chatting with a home-brewing assistant keep reading asides such as "I wrote 'kettle' above where I meant 'pot.'" The developer finds them distracting, but still wants the assistant to speak up if it gave a wrong fermentation temperature.

Claude Opus 5 narrates corrections to its earlier statements more than prior models do, which can be undesirable in a user-facing product. A prompt can restrict the narration to corrections that matter:

```text
Only correct an earlier statement when the error would change the user's code, conclusions, or decisions. State corrections plainly and briefly, then continue the task. For slips that change nothing for the user, make the fix and move on without noting it.
```

Under this instruction, a wrong temperature qualifies for a brief correction because it changes what the brewer does. A harmless wording slip is meant to be fixed without comment.